**Q: Our deal checklist has grown past two dozen items and the text report is hard to scan. Does the corporate-legal closing-checklist skill have anything more visual?**

It does. The closing-checklist skill in Anthropic's claude-for-legal repository tells Claude to offer a dashboard when the checklist has more than about 10 items, or any time the user asks for one. The offer is shaped around three views:

1. Counts by status: done, in progress, not started and at risk.
2. A critical-path view grouped by workstream.
3. A sortable grid with item, owner, due date and days-to-due.

Your checklist is past the threshold, so the offer applies, and on a shorter list you can simply ask.